Updating a Claude Tag Bundle credential covers two jobs in the Claude Tag API, which is in beta and limited to Claude Enterprise organizations. The first is rotation, which replaces the secret that Claude Tag uses when Claude calls an outside service from Slack. The second is editing the credential's description and reach: its name, its hosts, or its paths. Some of these edits aren't accepted on their own and must include the secret, and adding a host is one of them.